**We have a nightly job that mirrors people and roles from our HR system into Claude Console. Anything I should worry about before giving it broader credentials?**

Look closely at what it does with admins. A script that copies members and their roles into a Claude Console organization from another system, such as an HR system or an identity provider, becomes riskier once its credential can manage admins through the Admin API. At that point it can remove your admins or strip them of the admin role.

Managing admins covers inviting one, granting the role, and changing or removing one. Find out whether the job's credential has that power, for example an API key under the exception for API keys. If it does, read the sync logic and confirm how it treats admin accounts before you let it run.